**Building a DataRobot agent with LangGraph, CrewAI, LlamaIndex or NAT**

When a user names LangGraph, CrewAI, LlamaIndex or NAT while working on an AI agent for DataRobot, the DataRobot Agent Skills plugin in the Claude marketplace has a skill written for that request. References to the DataRobot agent template, to `agent_spec.md` or to a dress rehearsal point the same way. The work it covers is designing, building, coding or deploying the agent on DataRobot, and the skill is called `datarobot-agent-assist-build`.